A long sleep in the foreground is blocked when Claude is running through Amazon Bedrock, Google Cloud, or Microsoft Foundry, or with telemetry or nonessential traffic turned off. Anthropic's changelog lists this block together with new support in those setups for Monitor, the tool that streams a background command's output to Claude line by line. Both changes need version 2.1.310 or later of Claude Code.